A mismatch between a member's personal spend numbers and the organization's invoice can occur on a Claude Enterprise plan with usage-based seats. The numbers a member sees measure usage as counted against their spend limit, and they aren't amounts billed to the organization. This holds for both the spend this month figure and the daily spend figures shown in Settings > Usage.